**If I let Claude Code audit my Managed Agents security config, will it start editing my agent?**

It won't; the check changes nothing. The Claude API skill that ships with Claude Code includes this command:

```text
/claude-api managed-agents-secure
```

It compares an agent on Claude Managed Agents (beta), along with its environments and its vaults, against Anthropic's secure deployment guide. The report lists each setting to change with its recommended value, and it also lists the questions that only you can answer. Applying the changes is left to you.

Two preparations come first: update Claude Code, and set up the `ant` CLI for the workspace that the agent belongs to.